**Letting Claude know a job is unfinished**

"Three of 12 tablets have the new version. Call this tool again to continue." A message like that states how far an installation got and asks Claude for another call. It suits a tool on a remote MCP server that has stopped partway because the Claude app, on the web and desktop, caps each call at four minutes. When such a tool returns before finishing, the description of the remaining work goes in the tool's result.